Dropping an ID and keeping it are both correct reactions to a 404 `not_found_error` from the Claude Compliance API's endpoints for sessions on users' machines, depending on the wording. Keep everything queued for the next scheduled run when all calls, even the list call, report `Local sessions are not available.` Remove a single ID, whose transcript cannot be retrieved, when it is missing from `GET /v1/compliance/apps/sessions/local` and its read returned `Local session not found.` Status and type match in both responses, so the code has to read the message text.